**Q: `max_tokens` vs. task budget in a Claude agent loop. Same thing under two names?**

No. They differ in scope and in kind.

- `max_tokens` is a limit, and its scope is one request to the Claude API.
- A task budget is a target given to Claude, and its scope is one assistant turn.

An assistant turn can be much larger than a request. When Claude uses tools, the turn covers the first request and every later one that returns a tool result, up to Claude's full response. Take an agent with thinking on that looks up an order, checks stock and then replies. That is three requests in one turn. `max_tokens` applies to each of the three individually, while a task budget sets a target for all three together.